Before scripting the setup of your own bucket for Enterprise Frontier Safeguards (EFS, beta) through the Admin API, confirm three things. Your organization must already have access to EFS, since the requests keep erroring until it does. Every request must carry the beta header. If you use an access token, that token must hold the `org:admin` scope. Missing any one of these makes the setup calls fail. The Admin API refers to this customer-owned storage as External Storage.